**Cutting off a retired service with the Python SDK**

A podcast hosting company has retired its old analytics service. An existing rule lets Claude make some requests to it, and the platform engineer wants that rule to refuse everything to those hosts instead.

The rule is an allow entry, one kind of domain entry in a Claude Tag Bundle. The Claude Tag API, in beta for Claude Enterprise organizations only, converts it into a block entry with one update:

```python
client = anthropic.Anthropic()

domain = client.beta.organization.claude_tag.bundles.domains.update(
    "apr_01Tk7mWb4XcQ9dF2yLs8Vn3e",
    bundle_id="capp_011CZkZjLP1cWxj5EtMmdgbq",
    match={"ports": None, "methods": None, "path_patterns": None},
    action={"type": "block"},
)

print(domain.action.type)
```

The entry's ID, which starts with `apr_`, is the positional argument, and `bundle_id` is passed by keyword. Setting `ports`, `methods`, and `path_patterns` to `None` alongside the new `action` makes the block cover every request to the entry's hosts. The printed `domain.action.type` shows the new action.